**When `model` is filled in and when it is `null`**

`model` identifies the model that served a turn, such as `claude-opus-5-6`, on a message in a Compliance API local session transcript (Claude Enterprise, sessions on users' machines). It has a value only on assistant turns captured from the Claude API. Messages with role `user` carry `null`, and so does any assistant message whose `provenance` field, which marks exceptions to verified capture, is set. Client-asserted history and synthetic markers were not produced by a model, and for unavailable content the serving model is unknown.